**Status codes for the Message Threads `error_code` values**

Message threads, the Claude Messages API beta (header `message-threads-2026-08-12`) for server-held conversations, define five `error_code` values:

| `error_code` | Status |
| --- | --- |
| `thread_not_found` | 404 |
| `thread_fingerprint_mismatch` | 400 |
| `thread_already_continued` | 400 |
| `thread_continue_in_flight` | 400 |
| `thread_unsupported_request` | 400 |

Each of them is returned before the model runs. A request rejected this way uses no tokens, and the thread stays as it was.